**Q: My university set up single sign-on for Claude for Education, but I wasn't included in it. I've had a Free account on my campus email for ages and would hate to lose it. Can I still log in somehow?**

Yes, provided the university has not enabled the setting "Enforce SSO for Claude.ai." While that setting is off, people who have an existing Free, Pro, or Team account under their university email and are not added to the university's single sign-on (SSO) application can still get in by choosing "Continue with email." If the university does enable "Enforce SSO for Claude.ai," that route closes. Your account would not be deleted, but you would be unable to access it.